A CI maintainer stores Claude Code's machine-readable output as snapshot files and compares them byte for byte. After an upgrade, a few snapshots differ: where an invisible character once sat inside a string, the file now holds a backslash sequence.

Claude Code 2.1.311, dated October 26, 2026, changed how `--output-format json` and `stream-json` output is written. DEL, C1 control characters and Unicode format characters inside strings are emitted as `\uXXXX` escapes, where `XXXX` is the character's hexadecimal code. The parsed values are unchanged, so any consumer that runs the output through a JSON parser gets the same strings as before. Only tools that look at the raw text see a difference. Her fix is to parse both files and compare the resulting values, or to regenerate the raw snapshots once on 2.1.311 or later.